**I configured my Claude Code session to refuse cross-session messages, but `/status` looks exactly the same. Did it not take effect?**

An unchanged `/status` doesn't tell you either way. A session with `crossSessionInbound` set to `refuse`, the value that makes Claude Code discard incoming messages from your other sessions, displays nothing different in its own `/status`. Other sessions on the same machine also list it just as before. To confirm the refusal, look at the settings files that apply to that session and check the `crossSessionInbound` value. While you're there, remember that a `refuse` in `.claude/settings.json` or user settings can be overridden by the `--settings` flag and other sources.